# Defining a custom tool with `tool()` in the TypeScript Agent SDK

A custom tool begins with `tool()`, exported by `@anthropic-ai/claude-agent-sdk`. The function builds a type-safe tool definition for MCP (Model Context Protocol) servers created with the SDK. It is called as `tool(name, description, inputSchema, handler, extras?)`, and the value it returns has the type `SdkMcpToolDefinition<Schema>`.

Type safety comes from the third and fourth arguments working together. `inputSchema` is a Zod schema shape, typed `AnyZodRawShape`, that declares the input parameters. Either Zod 3 or Zod 4 can be used. `handler` holds the tool's logic as an async function `(args, extra) => Promise<CallToolResult>`, and its `args` parameter has the type `InferShape<Schema>`, which follows from the schema.

```typescript
import { tool } from "@anthropic-ai/claude-agent-sdk";
import { z } from "zod";

const searchTool = tool(
  "search",
  "Search the web",
  { query: z.string() },
  async ({ query }) => {
    return { content: [{ type: "text", text: `Results for: ${query}` }] };
  },
  { annotations: { readOnlyHint: true, openWorldHint: true } }
);
```

Here the schema declares one string parameter, and the handler destructures `query` from `args` and answers with a text content block.

The last argument carries annotations, which are behavioral hints for MCP clients. Their type, `ToolAnnotations`, comes from `@modelcontextprotocol/sdk/types.js` and offers five optional fields: `title`, `readOnlyHint`, `destructiveHint`, `idempotentHint` and `openWorldHint`. Clients should not base security decisions on any of them.

The search tool sets `openWorldHint: true` because a web search interacts with external entities. That value is also the field's default. A tool with a closed domain, such as a memory tool, sets it to `false`.